`{org_uuid}` and `{organization_id}` are the two path parameter names that identify an organization in the Claude Compliance API's Organizations endpoints. `{org_uuid}` appears in the users, user_preferences and roles endpoints. `{organization_id}` appears in the settings and security_posture endpoints.

```
GET /v1/compliance/organizations/{org_uuid}/users
GET /v1/compliance/organizations/{org_uuid}/user_preferences
GET /v1/compliance/organizations/{org_uuid}/roles
GET /v1/compliance/organizations/{organization_id}/settings
GET /v1/compliance/organizations/{organization_id}/security_posture
```